`opt_decision` is a field on two activity types in the Claude Compliance API feed (`GET /v1/compliance/activities`): `platform_clearance_workspace_grant_request_set` and `platform_clearance_workspace_program_request_set`. It reports whether a workspace is opted in or out of a clearance grant on the first type, or of a clearance program on the second. The field takes exactly one of three string values: `"opt_in"`, `"opt_out"` or `"unspecified"`. Code that parses these activities should handle all three.